**Signing out after a project ends**

A freelance developer has wrapped up a client project, during which he logged in to several of the client's dashboards so that Claude could work in them. He wants those logins gone before he starts the next job.

They live in Claude Desktop's built-in browser, the browser that opens beside the conversation, where logins stay saved across sessions until browsing data is cleared or they expire. To sign out of his sites, he opens the browser panel's **⋮** menu and selects **Clear browsing data**.

Two consequences follow. He'll need to sign in to his sites again, including the ones he still uses. The browser in Claude Code may be signed out too, which matters if he relies on logins there.

The built-in browser is available on Pro, Max, Ultra, Team, and Enterprise plans, unless an organization's owner has turned it off.